To pin Claude Desktop on 3P to exactly one credential source, with no fallback to another, an administrator names that source in managed configuration. The available choices are `external-idp`, `helper-script`, `interactive`, `static`, `vendor-profile` and `workforce`. The enum that holds the choice is supported from version 1.8555.0 onward, belongs to the Connection category, carries the in-app label "Credential kind", and is keyed as `inferenceCredentialKind`.